**Q: I'm new to Anthropic's Compliance API and I want to read my organization's effective settings. Where does the key go in the request?**

Anthropic's example for the Get effective organization settings endpoint puts a Compliance API key in the `Authorization` header as a bearer token. The header value is the word `Bearer`, a space, and then the key:

```bash
curl https://api.anthropic.com/v1/compliance/organizations/$ORGANIZATION_ID/settings \
    -H 'anthropic-version: 2026-10-21' \
    -H "Authorization: Bearer $ANTHROPIC_COMPLIANCE_API_KEY"
```

Here the key comes from an environment variable named `ANTHROPIC_COMPLIANCE_API_KEY`, and the double quotes around that header let the shell substitute its value. Which key you use matters: the organization you ask about must be in that key's organization hierarchy, or the call returns 404.